# Decision guide: what to ask Claude after the comparison

Once Claude has compared a set of vendor proposals in a chat, its reply can include more than a spreadsheet. It can list red flags, such as a long contract with a lengthy cancellation notice, an implementation fee buried deep in a proposal, or a feature that requires a minimum employee count. It can also recommend which vendor suits which priority. The next prompt depends on what still stands between you and a signature.

**If the vendors owe you answers, ask for call questions.** Claude turns the unclear terms, add-on costs, missing information and potential concerns that it found into a prep document for your vendor meetings. Use it to clarify points or negotiate better terms before you commit.

**If the cheapest option depends on growth, ask for a financial model.** Claude extracts data from the proposals and projects costs as the business scales. Where one vendor charges a flat rate and another charges per employee, request the breakeven team size and a chart of total cost across a range, such as 20 to 50 employees.

**If a CFO or team needs to see the reasoning, ask for a decision memo.** Claude synthesizes the comparison into a recommendation document, which saves writing up the analysis manually. Have it cover the cost comparison, why the chosen vendor fits better than the alternatives, what is given up by passing on the others, and what to negotiate before signing. Tables or charts can be included if needed.